**Design note: control plane and data plane in a Claude Managed Agents service written in Java**

A Managed Agents application does two kinds of work. The *control plane* covers creating and updating agents and environments. The *data plane* covers creating sessions that use an agent. The recommended design gives each plane a different owner.

**Control plane: the `ant` CLI.** Agents and environments are defined as files in version control. Running `ant apply` syncs those files to the platform. This is the recommended alternative to building the same objects from application code.

**Data plane: the application.** The Java service, using the Anthropic Java SDK's beta namespace, calls `client.beta().sessions().create` and supplies an agent ID that it has stored.

The split works because an agent is persistent. Once it has been created it can be referenced by ID in every session that follows, so the running service has no need to make a new one. The model, the system prompt and the tools all live on the agent object, which places them on the control-plane side.

One question comes up often: what if a single session needs a different system prompt or tool set? That does not require a new agent. The session's `agent` parameter has a form called `agent_with_overrides`, which replaces the model, system prompt or tools for that one session only.

Programmatic provisioning remains available through `client.beta().agents().create` when a team must create agents from code. In that case the returned ID is still stored and reused across sessions.